**`code.claude.com` on the Claude Code allowlist**

`code.claude.com` serves Claude Code documentation lookups. Two kinds of traffic reach it from Claude Code: lookups made by claude-code-guide, an agent built into Claude Code, and pre-approved requests from the WebFetch tool. The cost of blocking the host is narrow. If a proxy or firewall denies `code.claude.com`, documentation lookups are affected and nothing else in Claude Code is.